**The longest bar in the trace is an events stream**

*Hi! Looking at my first Claude Managed Agents trace, `anthropic.sessions.events.stream` stretches across almost the full timeline. Is that request hanging? There's also a tiny `list` one at the beginning.*

That shape matches Anthropic's own example trace of a chat request. When your application starts the Anthropic SDK's session tool runner, the runner lists the session's events and streams them. OpenTelemetry records those two requests as `anthropic.sessions.events.list` and `anthropic.sessions.events.stream` spans. In the example, the list span is short and sits at the start, while the stream span runs for nearly the whole trace. A long stream span on its own is therefore no sign of trouble. To see what the agent was doing during that time, open the `anthropic.session.turn` spans.